**Get Tunnel with curl**

Get Tunnel, the Claude API endpoint that fetches an MCP tunnel by ID, can be called with curl as shown below. The command sets `anthropic-version` to `2026-10-21`, includes the required beta header `anthropic-beta: mcp-tunnels-2026-06-22`, and passes the API key as a Bearer token in the `Authorization` header. The Tunnels API is in research preview and may change without a deprecation period.

```bash
curl https://api.anthropic.com/v1/tunnels/$TUNNEL_ID \
    -H 'anthropic-version: 2026-10-21' \
    -H 'anthropic-beta: mcp-tunnels-2026-06-22' \
    -H "Authorization: Bearer $ANTHROPIC_API_KEY"
```